To cut clutter, a newsroom's research assistant strips repeated passages from the saved conversation before each follow-up request. The repeats show up when `claude-fable-5-1` refuses partway through a background brief and a second model writes the same section afresh.

The cleanup is aimed at the wrong copy of the data. With Resumable Messages (beta) on the Claude API, another model might take over a refused turn, and it starts again, after the `fallback` block that marks the handover, any refused text that no tool result followed. `messages` must still hold every complete block exactly as the API returned it, and that includes the earlier version of the restarted passage. Only the reporter's view loses that version.

The assistant should move its filter into the rendering step, send the history untouched, and keep the `resumption-2026-10-08` beta header on later requests.